**Three thinking errors that are easy to confuse**

Requests to the Claude API can fail over thinking for unrelated reasons, and each failure below has its own remedy.

**1. A field sent without its beta.** When a replayed thinking block no longer matches its conversation (the system prompt, tools or an earlier message changed), models such as Claude Fable 5.2 and Claude Opus 5.6 return a "bound to a different conversation" 400. One way out is to resend with `thinking.block_binding.prefix_mismatch_behavior: "drop_block"`. That field belongs to the beta `thinking-binding-controls-2026-08-01`, and a developer who omits the header gets a new 400 ending in `block_binding: Extra inputs are not permitted`. The beta can be used on Bedrock, Vertex, Claude Platform on AWS and the Claude API; whether Foundry has it is unconfirmed.

**2. A tampered signature.** Sometimes the message begins ``Invalid `signature` in `thinking` block`` and never says the block is bound to a different conversation. That shorter form points to a signature that was tampered with. No value of `prefix_mismatch_behavior` changes the result, so `"drop_block"` does not help: the response is always a 400.

**3. A budget larger than the output limit.** Extended thinking on Opus 4.6 and earlier models takes a `budget_tokens` value, which has to be smaller than `max_tokens`:

```
# Error: the budget exceeds max_tokens
thinking: budget_tokens=10000, max_tokens=1000

# Accepted
thinking: budget_tokens=10000, max_tokens=16000
```

The first case is fixed by adding a header, and the third by adjusting two numbers. In the second, the signature itself is the problem.